**Q: What's the go/no-go signal for tearing down the old install during a certificate option change on a Claude Enterprise MCP tunnel? Everything looks healthy.**

The signal is the setup page's tool call test. Continue only when the second install, the one with the new certificate option, passes it. Until then, don't move added hosts and don't remove the first install. A healthy-looking stack isn't proof, because the proxy can't detect a server certificate that the tunnel doesn't trust, so the stack can look healthy while each request fails. The exception is early removal of the first install, which happens before the second is set up and only when three specific certificate authority conditions all hold.